Tired of supplying a weather service's API key on each run, the developer of a kite-festival planning agent thinks of saving it as `/keys.md` among the notes that the agent keeps between sessions.

Those notes are a Claude Managed Agents memory store (public beta), and a store must never hold credentials, API keys or tokens. Memories persist across sessions and are returned verbatim into future contexts. A key written once is replayed into every later session that mounts the store, including sessions that have nothing to do with weather.

The key belongs in a vault `environment_variable` credential instead. The store can keep harmless facts such as which beaches suit large kites. If the file has already been written, the developer should delete that memory and also redact the affected memory versions, the immutable snapshots that each change to a memory produces.